**`citations.enabled` on search results**

The `citations` field of a Claude API `search_result` block controls whether Claude attributes its answer to that result. It is off by default. With `enabled` set to `true` in a Messages API request, Claude attaches citation references to the response text blocks that draw on the result. Search results are available on every model, `claude-opus-5-6` among them. In Managed Agents, each block must include `citations` with `enabled` set to `true`, although `agent.message` events still carry no citations.

```json
{
  "type": "search_result",
  "source": "https://docs.company.com/guide",
  "title": "User Guide",
  "content": [{ "type": "text", "text": "Important documentation..." }],
  "citations": { "enabled": true }
}
```